Most tasks no longer need input from a second model, Anthropic wrote on December 21, 2026, because models have grown much more capable since the feature providing that input was first introduced. Anthropic offered this as its explanation, in a Claude changelog entry, for turning off that feature in Claude Code. The feature it was describing is the experimental advisor.